**Q: I heard Extended Thinking has to be on or Claude can't work on spreadsheets. True?**

That is mistaken. Extended Thinking is an optional addition when you ask Claude to understand and extend a spreadsheet. What it offers is room for Claude to develop sophisticated layouts and logic during multi-step tasks, such as explaining an inherited model, annotating its formulas, and then extending it across several tabs. The required pieces are different. You upload the spreadsheet so Claude can read its formulas and trace cell references, and you enable file creation in settings so Claude can produce an extended version with working formulas.